**Q: My Claude agent barely thinks and mostly calls tools. So effort is irrelevant for me, right?**

That assumption is mistaken. On the Claude API, effort sets how many tokens the model spends overall, and that spending covers thinking, text and tool calls. How it divides among the three differs by model, so test your own model on an eval to see the effect.

Know what a lower level buys. The model gives up some capability and writes fewer tokens, which makes each call shorter. Output speed stays about where it was: tokens arrive at roughly the same rate, and the time saved comes from there being fewer of them. Because capability is what you are trading, check quality alongside seconds before shipping a lower level.